**Anthropic.Vertex 0.2.0 and 0.3.0: Vertex locations**

Anthropic.Vertex, the Vertex AI package of the Anthropic C# SDK, expanded its location support in two consecutive releases one week apart. Version 0.2.0, released on 2026-04-03, added support for the Vertex US multi-region endpoint. Version 0.3.0, released on 2026-04-10, added support for the Vertex EU region.